Twelve regional workspaces serve a car wash chain's loyalty chatbot, and its backend developer wants a script that moves them all to a new Amazon S3 bucket. The workspaces use customer-owned storage with Enterprise Frontier Safeguards (EFS), in beta on Claude Platform, and the Admin API covers the change.

The script's order:

1. Register the new bucket.
2. Activate it.
3. Send the attach request for each workspace, with the new bucket's ID.

For any workspace whose `transcripts_storage` field names the old bucket, the script sets that field to the new bucket's ID in the same attach request. It sends no detach beforehand, because new Sealed Safety Data could then go to Anthropic-managed storage. The old bucket and Anthropic's access to it stay in place, since the move isn't immediate.